`parentSettingsBehavior` set to `"merge"` belongs in a computer's Claude Code managed settings when the JSON on the Enterprise Admin Console's **Claude Code** page should apply in Code sessions of Claude Desktop 19.56994.0 or later. Without it, Claude Code ignores most of the JSON in Code sessions on that computer. If the managed settings also set `allowManagedHooksOnly` to `true`, the JSON's hooks don't run in Code sessions there, so the admin adds the hooks to the managed settings too.

```json
"parentSettingsBehavior": "merge"
```